**We're new to the self-hosted Agent Proxy. If a Claude Code session POSTs data to one of our services, does Anthropic get the payload?**

Not through the check. Today, the checks the proxy sends Anthropic before forwarding a request include neither request nor response bodies, and bodies pass directly between the proxy and the host.

Two exceptions apply. GitHub traffic that the proxy relays to Anthropic goes with its body. And when the host is Anthropic's, such as one allowed by default, the request reaches Anthropic or the provider that serves the site, body included. A third-party provider serves `code.claude.com/docs` and `claude.com/docs`, for example. Separately, what Claude itself reads and writes in the session reaches Anthropic, such as in the transcript.